**`oidc_federation` and `user_oauth` profile auth modes**

`oidc_federation` and `user_oauth` are the two auth modes with which Claude Code uses Anthropic profiles, the named credential configuration files in the Anthropic configuration directory. A profile has the mode `oidc_federation` when you set it up for Workload Identity Federation (WIF). It has the mode `user_oauth` when you ran `ant auth login`, or when you signed in to a Claude Console account without an API key.